**The early-stop guard in a Claude async tool loop (Python)**

The early-stop guard is a three-line test that follows each Messages API request in Anthropic's example loop for async tools, which run slow work in the background. It lets two values of `stop_reason` through: `tool_use` and `end_turn`. Any other value, `max_tokens` for instance, is printed after the words `Claude stopped early:`, and the function returns. That response never enters `messages`, the conversation history.

```python
if response.stop_reason not in ("tool_use", "end_turn"):
    print(f"Claude stopped early: {response.stop_reason}")
    return
```